The basic RAG (retrieval augmented generation) pipeline in the Claude Cookbook guide of July 2, 2024 sometimes produced general answers that sounded reasonable but missed the specific documented facts. In the recorded run, where Claude 3 Haiku generated the answers, one question concerned metrics for a classification system. The pipeline listed F1 score, consistency, structure, speed and bias/fairness. The reference answer named two other metrics: 95th percentile response time and average cost per classification. Claude 3.5 Sonnet, the judge, marked the answer incorrect and noted that cost was not mentioned at all.